`read:compliance_user_data` is the Claude Compliance API scope for reading from the chats, messages, files, artifacts, projects, sessions, organization users, user preferences and group-members endpoints. The read-only audit scope `read:org_audit` is accepted in its place. A key with neither receives a 403 of type `permission_error`, for example:

```text
Missing required scopes. Got: ['read:compliance_activities'] Needed one of: ['read:compliance_user_data', 'read:org_audit']
```